**Q: Must I rebuild Claude's reply field by field before I can put it in my history slice? The response and the request entries look like different Go types.**

No rebuilding is needed. The Anthropic Go SDK provides `message.ToParam()`, which converts a response into an entry for a `[]anthropic.MessageParam` history. Append it, add the next user turn, and send the whole slice again:

```go
messages = append(messages, message.ToParam())
messages = append(messages, anthropic.NewUserMessage(
	anthropic.NewTextBlock("Now give a shorter version."),
))

message, err = client.Messages.New(context.TODO(), anthropic.MessageNewParams{
	Model:     anthropic.ModelClaudeOpus5_6,
	Messages:  messages,
	MaxTokens: 1024,
})
```

Tool-calling loops use the identical first line. There, the user message that follows the converted reply carries tool results in place of typed text.